Checking plans and onboarding status from Claude is the subject of the tools `check-onboarding-status`, `check-billing-plan` and `check-affiliate-plan`. Affiliate work is the subject of another three, `get-affiliate-listings`, `get-affiliate-skill` and `enable-affiliate-store`. Both groups come from the same Claude marketplace plugin for TikTok Shop sellers, AfterShip Channels for TikTok Shop.